`For a public repository /ship doesn't commit anything for you` and `from this window /ship doesn't push to a public one` are messages from `/ship`, the Claude Code command that opens a pull request. The command looks at the repository before it commits, and these messages concern a public one. On seeing either, commit your work yourself, on a branch other than the default branch. If you're in VS Code or the Desktop app, switch to a terminal session. Then run `/ship` again with the same arguments.